**Q: Does "idle" mean finished for a Claude Managed Agents session? I need an exit condition for my Ruby stream loop.**

A: Not always. A `:"session.status_idle"` event also arrives when the session is waiting on you, so check `event.stop_reason.type`. If it's `:requires_action`, keep reading the stream. For any other stop reason, leave the loop.

```ruby
client.beta.sessions.events.stream_events(session.id).each do |event|
  case event.type
  in :"session.status_idle"
    break unless event.stop_reason.type == :requires_action
  in :"session.status_terminated"
    break
  else
    # handle tool-use and message events here
  end
end
```

The idle branch only decides whether to continue. Answer each paused call at its own event: when an `:"agent.tool_use"` or `:"agent.mcp_tool_use"` event has `evaluated_permission == :ask`, send a `user.tool_confirmation` through the Ruby SDK's beta `client.beta.sessions.events.send_`.